**Q: I'd been treating the 4D Framework as a straight line: delegate, describe, discern, be diligent, done. A colleague says it's arranged some other way. Who's right?**

Your colleague is. Anthropic's 4D Framework for AI Fluency arranges its four competencies as the Two Nested Loops, one sitting inside the other. The inner loop is made of Description and Discernment, which run inside the work itself. Around it is the outer loop, made of Delegation and Diligence, which run around the work. In practice, the back-and-forth of describing, evaluating and refining happens within a larger frame of decisions about what you hand over and what you remain responsible for when the work is released.